For someone without strong hosting preferences, the quickest route to an OAuth-protected MCP server is usually to let the host company operate the authorization server. The developer writes the tool logic, and an MCP-focused hosting provider with built-in DCR/CIMD support (Dynamic Client Registration and Client ID Metadata Document) takes care of the OAuth plumbing. That is the advice in the auth reference of Anthropic's `build-mcp-server` skill, which adds that each provider's documentation should be consulted for what it currently supports.